**Q: The usage report response has a `next_page` string in it. What do I do with that?**

Send it back as the `page` query parameter to get the next batch of results. Both endpoints of Claude's legacy Usage and Cost API (for Claude Console organizations), the usage report and the cost report, page the same way. Make the first request, for example with `limit=7`. If the response has `"has_more": true`, repeat the request with `page=` set to the `next_page` value:

```bash
curl "https://api.anthropic.com/v1/organizations/usage_report/messages?\
starting_at=2025-01-01T00:00:00Z&\
ending_at=2025-01-31T00:00:00Z&\
limit=7&\
page=page_xyz..." \
  -H "anthropic-version: 2026-10-21" \
  -H "x-api-key: $ANTHROPIC_ADMIN_KEY"
```

Take the new `next_page` from each response, and stop when `has_more` is `false`.